A mid-response handover in server-side fallback requires no erasing. The handover is the moment when the Claude API, having met a refusal, lets another model take over inside the same call; the feature is in beta under the header `server-side-fallback-2026-07-01`. The fallback model continues from the text that has already streamed, so an app showing output live leaves it on screen. One exception exists: a stream whose stop reason is `refusal` was answered by no model, and its text is discarded.